Why shouldn't a CLI tool repeatedly ask your server whether the browser sign-in has finished? The person who approves may not be the person running the tool. If the link was forwarded, the victim's approval reaches your server, and the tool's operator is signed in as the victim. The server's check of the `state` value passes in that case, because matching `state` says nothing about who approved. Sign in with Claude (beta) avoids this by having a waiting app receive the callback and finish on the originating device.